**Q: My apply on the Claude Tag Slack workspace resource failed because the API refused to clear a setting I'd left out. Am I right that nothing was partially changed?**

Correct. When the API refuses a clearing during an apply of `anthropic_beta_claude_tag_slack_workspace` in the Anthropic Terraform provider, the apply fails and changes nothing.

Terraform tries to clear every setting that `settings` omits, and two of those clearings can be rejected. The API can refuse to clear `guest_policy`, which governs what Claude does in a channel while a Slack guest is present. It also refuses to clear an `environment_id` that names a restricted runner pool. In both cases the fix is to add the stored value to `settings`. Importing the workspace and running a plan shows what is stored.